An IT administrator at a logistics company heard from staff on standard seats that they couldn't work with Claude Fable 5.1. The company is on a seat-based Claude Enterprise plan. For standard seats on that plan, Claude Fable 5.2, Fable 5.1, and Fable 5 fall outside the plan's usage limits. Staff can use them only if the organization has enabled usage credits, which pay for usage beyond what the plan includes.

The administrator should check whether usage credits are enabled for the organization, and also whether the model itself is enabled, since an owner controls which models are available on Enterprise plans. Once both are in place, Fable usage on those standard seats runs on pay-as-you-go credits from the start.